**Q: Reviewing a colleague's Linked billing setup before we link anyone. What should I look for in the Claude Console?**

Open the OAuth app's page and confirm these points for the Linked billing beta on Claude Platform:

- No warning says that the app can't authenticate.
- The **Client authentication** tab displays your identity provider along with its **Expected audience**.
- That same tab displays the operator service account (the account that bills linked customers) and the app's default workspace.
- The **Permissions** tab has `billing:attribution` turned on under **Billing**.
- **Offline access** is turned on in the **Permissions** tab too, if your team chose to get refresh tokens.

The last item is conditional: an app that bills only with the operator's own credential leaves **Offline access** off.